**Q: Prerequisites for running the Managed Agents MCP server in TypeScript?**

The `managed-agents/mcp-server-typescript` quickstart in anthropics/claude-quickstarts, which lets Claude clients drive Claude Managed Agents through MCP tools, lists four requirements. You need Bun, the `ant` CLI at version 2.0 or later, `@anthropic-ai/sdk` ≥ 1.0.0, and Anthropic authentication. The CLI installs with:

```bash
brew install anthropics/tap/ant
```

Authentication can be done either way: run `ant auth login` once, or get an API key from platform.claude.com. If you use the key, create `.env` with `cp .env.example .env` and put the key in it as `ANTHROPIC_API_KEY`.